**Q: Do plugin security scan results appear anywhere in the Compliance API, and is the result just pass or fail?**

They appear in GET `/v1/compliance/activities` as `claude_plugin_security_scan_completed`, which records that a security scan of a plugin completed and produced a verdict:

```
GET /v1/compliance/activities?activity_types[]=claude_plugin_security_scan_completed
```

The result has more than two outcomes. The `verdict` field is one of five values: `pass`, `warn`, `fail`, `unknown` or `unspecified`. Code that treats everything other than `fail` as a pass would misread three of them.

Each activity carries `scan_id`, the identifier of the scan. The scanned plugin is described by `plugin_id`, `plugin_name` and `plugin_version`, all of which are optional and nullable.